When an adverse event in a trial is not serious, the schedule for reporting it is whatever timetable the protocol specifies. The investigator has two obligations for such events: record them, and report them to the sponsor on that timetable. The requirement comes from 21 CFR 312.64(b), which Anthropic's clinical-trial-protocol skill quotes in Section 8.3.5 of its FDA clinical protocol template.